**One place for a newsletter, a podcast and a reader forum**

A retired chef runs a weekly recipe newsletter, a monthly audio show and a discussion space for readers, all on beehiiv, the newsletter, podcast and community platform. She wonders whether Claude could help across the whole operation or only with the writing.

The Beehiiv plugin, listed in the Claude plugin marketplace, covers all three sides of the platform. It is for drafting and editing posts, managing subscribers and segments, setting up automations, scheduling podcast episodes, moderating communities and reading analytics. Her recipes fall under posts, her audio show under episode scheduling, and her discussion space under community moderation.

To get it, she opens the listing at claude.com/marketplace/plugins/beehiiv and selects "Add to Claude", which opens in a new tab.